**How to pull one day of artifact activity from the Claude API**

These steps retrieve an organization's artifact-creation numbers with the Claude API's Get Artifact Activity endpoint.

1. Use an API key that carries the `read:analytics` scope. The endpoint requires it.

2. Choose the day. The `date` query parameter is required, is read as a UTC date, and is written as YYYY-MM-DD. The earliest accepted value is 2026-01-01.

3. Allow for the lag. Data is typically available one day later, although the delay varies by query. If the date is too recent, the error names the latest available day, which you can use for the next attempt.

4. Send the request:

```bash
curl -G https://api.anthropic.com/v1/organizations/analytics/artifacts \
    -H 'anthropic-version: 2026-10-21' \
    -H "Authorization: Bearer $ANTHROPIC_API_KEY" \
    -d 'date=2026-09-01'
```

5. Read the `data` array. This request has no `group_by[]` parameter, so it returns the complete (`artifact_type`, `is_shared`) cube: activity broken out by artifact MIME type and by whether the artifacts have ever been shared.

6. Skip pagination. An ungrouped cube arrives whole, and its `next_page` field is always null. Paging applies only after you add `group_by[]`; a follow-up request then sends the opaque cursor from `next_page` as the `page` parameter. Without `group_by[]`, `page` is not valid.

7. Treat fresh numbers as provisional. A day's figures may be revised by a few percent over the following days, so a count fetched on September 2 for September 1 can differ slightly from the same query run later that week.